**`mcp_authentication_failed_error` vs. `mcp_connection_failed_error` with a `wag` credential: what's the difference?**

Both are error types on the `session.error` event that a Claude Managed Agents session emits when a workload authorization grant (the beta `wag` credential type) fails while the session is connecting to the MCP server.

- `mcp_authentication_failed_error` means that the grant or the access token was refused.
- `mcp_connection_failed_error` means that the token endpoint was unavailable.

In either case the turn doesn't stop. It continues without that server's tools, so check the session's events for `session.error` rather than expecting the turn to end. A failure during a tool call is reported differently, as an `agent.mcp_tool_result` event with `is_error` set.